A team paying $5 / $25 USD per million tokens (MTok) for Claude Opus 5 saw a lower-priced Opus model appear on September 22, 2026, at $4 / $20 USD per MTok. Anthropic aimed it at knowledge work and agentic coding that runs for a long time. It came with always-on adaptive thinking, up to 128k output tokens, and a context window of 1M tokens. That model is Claude Opus 5.5, requested as `claude-opus-5-5`.